Version 1.32.0 is the ant CLI release to check for before trying to follow a Claude Managed Agents session live from a terminal or a local browser viewer. That release and any later one meet the requirement, while earlier ones do not. The command that carries this minimum is `ant beta:sessions connect`, so update the CLI first if your installed copy predates 1.32.0.